`BetaRunnableTool` in the Claude PHP SDK pairs a run closure with a JSON schema for the tool's inputs. It generates no schema itself, so the developer writes that schema by hand in the raw format. This differs from the automatic schema generation that the beta Tool Runner offers in Python, TypeScript, Java, Go and Ruby. The raw format also serves the manual tool-use approach and SDKs that lack tool runner support.